One button labeled "Reconnect" handles every billing problem in a film-script breakdown tool, and it always disconnects the production company before starting over. The developer wonders whether that disconnect is really needed each time.

It isn't. Linked billing, the beta Claude API feature that lets customers pay through their own Claude organization, has two separate recovery terms:

* **Approve again** sends the customer through the same approval as when they first linked. It uses their existing user profile, and you don't unlink them first.
* **Link again** means following the separate "Link a customer again" procedure, which covers each case.

Which one applies depends on the event. Giving a linked customer a refresh token calls for approving again. Recovering from an archived operator service account, the back end's billing identity, calls for linking again. The tool should treat them as two flows.